You connect your test server as a custom connector in Claude, and the browser jumps past your authorization endpoint before you can touch the URL. Testing beta sign-up with Claude from a connector still requires loading that endpoint again with `&idp_hint=claude` on the end. To recover the address so that you can append the parameter and reload, copy it from the network panel of your browser.